Smart Reports, which aggregate an organization's usage over a date range, have two renderings, and the Claude compliance activity feed at `GET /v1/compliance/activities` logs access to each one separately. Opening or downloading the version that ties findings to individual members produces `claude_insights_report_attribution_viewed`. Opening or downloading the default version, in which no member is identified, produces `claude_insights_report_viewed`. A filter meant to catch both kinds of access needs both names:

```
GET /v1/compliance/activities?activity_types[]=claude_insights_report_viewed&activity_types[]=claude_insights_report_attribution_viewed
```